A frustrated customer has hinted at cancelling, and now asks Lucia, a support agent at an e-learning platform, for a one-off workaround. The topic isn't pricing or legal, so she assumes she can answer on the spot.

Subject matter is only part of the test in the `/customer-research` skill from Anthropic's customer-support plugin. The skill also calls for escalating or verifying because of the circumstances around an answer, namely when:

- the answer could set a precedent or create expectations
- contradictory information was found in the sources
- the answer requires specialized expertise that is lacking
- the customer is at risk and the wrong answer could exacerbate the situation

Two of these apply to Lucia. A one-off workaround could set a precedent, and this customer is at risk, so a wrong reply could make matters worse. The skill's guidance is to verify or escalate first.